Lena is a junior developer adding a video room to a museum's virtual-tour site. Her TypeScript build shows two errors: one on the line that imports the stylesheet, and one on the settings object she passes when joining. She is tempted to silence both.

The Zoom plugin's `ui-toolkit/web` skill lists both as common issues with the Zoom Video SDK UI Toolkit. For the CSS import error, it says to configure TS/CSS handling, preferably with a global `*.css` module declaration, and to avoid `@ts-ignore` except in throwaway demos:

```typescript
declare module "*.css";
```

For the config type error, the skill's fix is to type the config as `any`, as its React example does:

```typescript
const config: any = {
  videoSDKJWT: jwt,
  sessionName: sessionName,
  userName: userName,
  sessionPasscode: '',
  features: ['video', 'audio', 'share', 'chat', 'users', 'settings'],
};
```

The museum site is not a throwaway demo, so Lena adds the global declaration and leaves `@ts-ignore` out.